Message Batches API pricing is 50 percent below standard Claude API prices. The discount is not limited to one token type: input tokens, output tokens and any special tokens all receive it. In exchange, requests are processed asynchronously, so the API suits tasks such as large-scale evaluations or bulk content generation that do not need an immediate response.